Testing a photo studio's Claude cleanup agent has an obvious hazard: one of its tools deletes files from client galleries. The developer wonders whether to fake every tool and inspect only what the agent says.

For an eval (inputs, a runner and a grader), the preference is to measure real outcomes through the app's real entry point whenever possible. Stubbing, which replaces a tool with a stand-in, is the fallback for cases that can't run safely or reproducibly. Two causes qualify: tools with real-world side effects (sending emails, writing to databases, deleting files), and tools that depend on live external state that has since changed.

The delete tool qualifies. If the flow can't be run safely against it, he stubs that tool, optionally replaying canned tool results, and grades the model's tool calls and response text instead of the downstream effect.